Priya runs infrastructure for a small logistics company, and she wants to set one baseline for all of her agent's memory tools without writing an entry for each. Her agent is a Managed Agents agent on Amazon Bedrock, defined with the `anthropic_beta_bedrock_agent` resource in the Anthropic Terraform provider, which is in public beta.

The baseline lives in `tools.memory_toolset_20261030.default_config`, the default configuration applied to all tools in the memory toolset. It has two attributes, both optional: `enabled`, a Boolean, and `permission_policy`, a nested set of attributes. Priya can set either one, or both:

```terraform
tools = [{
  memory_toolset_20261030 = {
    default_config = {
      enabled           = true
      permission_policy = { always_allow = {} }
    }
  }
}]
```

If a single tool needs different settings later, an entry in the toolset's `configs` list overrides these defaults for that tool.